**Claude called `list_calendar_events` and `create_calendar_event` in one response. I assumed I label each answer with the tool's name. Is that how the Claude API pairs them up?**

The pairing runs on the call's ID instead. Every `tool_use` block, which is Claude's request to run a tool, has a unique `id`. After executing the tool, your code returns the output in a `tool_result` block and sets `tool_use_id` to that same `id`. In the Python SDK, with `run_tool` as your own dispatch function:

```python
tool_results = []
for block in response.content:
    if block.type == "tool_use":
        result = run_tool(block.name, block.input)
        tool_results.append(
            {
                "type": "tool_result",
                "tool_use_id": block.id,
                "content": json.dumps(result),
            }
        )

messages.append({"role": "assistant", "content": response.content})
messages.append({"role": "user", "content": tool_results})
```

Both results travel back together in one user message, each pointing at the request that it answers.